**What the `.bak` folders hold during a Claude for M365 swap**

The `.bak` folders in `Default\IndexedDB` are the store that Claude for M365 on Windows was using before an administrator swapped an earlier store in. They contain the chats and skills that the user created between the Microsoft 365 update and the swap. The copied-in folders beside them are the live store: they carry the earlier chats and skills, and everything the user creates while the swap stays in place is written there too. Because the add-in reads one store at a time, chats in the `.bak` folders don't appear.